**A three-hour program on working with AI in science**

A scientist who wants a structured way to learn AI-fluent working methods, and who can set aside roughly 3 hours, can find one on Claude Academy. The material is divided into 40 lessons. Anyone hoping for a credential should know in advance that no completion badge is awarded at the end. The program is called AI Fluency for Scientists and is currently in beta.